A roofing contractor's crew-scheduling bot, written with the Python SDK, looks up weather for outdoor jobs. For an indoor attic job the lookup should disappear, but deleting it from `tools` would invalidate the prompt cache for the whole conversation.

Mid-conversation tool changes (beta) withdraw the tool by name. On the Claude API, the call goes through `client.beta.messages.create` with the beta header in `betas`:

```python
client = anthropic.Anthropic()

response = client.beta.messages.create(
    model="claude-opus-5-6",
    max_tokens=1024,
    betas=["inline-tools-2026-09-15"],
    tools=[{
        "name": "get_weather",
        "description": "Get the current weather for a location.",
        "input_schema": {
            "type": "object",
            "properties": {"location": {"type": "string", "description": "City name"}},
            "required": ["location"],
        },
    }],
    messages=[
        {"role": "user", "content": "Plan the attic insulation job."},
        {"role": "system", "content": [{
            "type": "tool_removal",
            "tool": {"type": "tool_reference", "name": "get_weather"},
        }]},
    ],
)
```

From the system message onward, `claude-opus-5-6` is no longer offered `get_weather`. The `tools` array stays as declared and earlier turns remain byte-identical, so the cache still hits.